**Why a field from Claude's reply is read as `contact["demo_requested"]` in Ruby**

A Ruby developer who wrote the schema with symbol keys, such as `demo_requested: { type: "boolean" }`, gets string keys back after parsing. With a raw schema, Claude's structured output (a reply conforming to the JSON schema in the request) is JSON text held in a content block, and parsing that text yields entries like `"demo_requested" => true`.

```ruby
text = response.content.find { it.type == :text }.text
contact = JSON.parse(text)
p contact["demo_requested"]
```

Two calls do the work in the Claude Ruby SDK: `response.content.find { it.type == :text }.text` retrieves the text, and `JSON.parse` converts it to a hash.